**Q: When exactly does a per-message effort change kick in? Very next response?**

Not always. On the Claude API, per-message effort (beta `mid-conversation-output-config-2026-07-01`, supported models and platforms only) is a system message with empty content:

```json
{"role": "system", "content": [], "output_config": {"effort": ...}}
```

It governs later turns, with one timing exception. When the turn before it consists only of `tool_result` blocks, the new level is deferred until a user turn arrives with new input. Suppose a test-runner tool returns failures and you append the effort message right after that result. The following tool-loop steps keep the earlier effort, and the change applies once the user sends something new.